Devin's upcoming release at a scheduling startup removes a field that partner apps depend on, and it also alters a database table. A generic list of release steps would miss both risks, so he is looking for a way to get checks that fit this particular change.

The `/deploy-checklist` skill in Anthropic's Engineering plugin customizes its checklist from what the user says about the deploy. It gives three examples:

- "We use feature flags" adds flag verification steps.
- "This includes a database migration" adds migration-specific checks.
- "This is a breaking API change" adds consumer notification steps.

Devin runs `/deploy-checklist` with his release name and tells Claude that the release includes a database migration and is a breaking API change. The checklist then gains checks for the migration and steps for notifying the API's consumers, alongside the standard items.